When revenue accountants each extract ASC 606 fields their own way, exceptions scatter across five inboxes. A team using Claude Cowork can get one extraction method and one exception queue by packaging its field list, policy memo and standard-deal definition and sharing the result. After finishing a task, tell Claude "Make what we've done in this task so far into a skill, or edit the /journal-entry skill with my feedback." The outcome, whether newly saved or adapted from the Finance plugin, is a customized contract-to-ledger skill.